**A user shared content from a chat as a code artifact. Does deleting the chat cover it?**

*I guessed that Claude's own artifacts might go with the chat and only user-shared ones would stay, or maybe the reverse. Which is it on Claude Enterprise?*

Neither guess holds for code artifacts: both kinds stay. Deleting a chat leaves the code artifacts that Claude created in it, and it also leaves the ones that a user created by sharing content from it.

The Compliance API has a separate endpoint for them, Delete code artifact. Add that call to your cleanup alongside Delete chat, since a `claude_chat_deleted` confirmation for the chat doesn't mean that its code artifacts were removed.